**Revoking access to a member's personal plugin from a script**

An admin script cannot take a colleague off the access list of a plugin that sits in another member's personal marketplace. In Claude Enterprise, access to such member-owned plugins comes from shares, which the owner manages in claude.ai, and the Plugins API offers only a listing:

```
GET /v1/organizations/plugins/{plugin_id}/shares
```

Organization-owned plugins work differently. Their audience is governed by installation settings, a separate resource with its own `GET`, `POST` and `DELETE` endpoints.